Any client or proxy that pins a leaf or intermediate certificate for Claude's hosts should have those pins removed, and its curve support should be checked now. The majority of clients will keep working as they are. The reason for the check is a certificate change affecting `claude.ai`, `platform.claude.com`, and the Claude API host `api.anthropic.com`, whose TLS certificates are moving to P-384 keys.